**How to Set Up and Adjust the AI Governance Legal Plugin**

AI Governance Legal, available in the Claude marketplace, comes with six skills. Three of them concern setup and organization: cold-start-interview, customize and matter-workspace. The remaining three are ai-inventory, aia-generation and policy-monitor.

**Teach the plugin your practice.** Run the cold-start-interview skill. It learns your AI governance practice and writes a file at this path:

```
~/.claude/plugins/config/claude-for-legal/ai-governance-legal/CLAUDE.md
```

The interview builds that file from materials that include your AI policy and a reference impact assessment, so have both ready.

**Change one thing later.** When a single detail shifts, you do not need to repeat the whole interview. The customize skill guides you through a change to your AI governance practice profile. Among the things it can adjust are your risk posture, your escalation contacts and your use-case registry entries. If an escalation contact changes, for example, customize is the skill for updating that item alone.

**Keep engagements apart.** The matter-workspace skill manages matter workspaces. It supplies the file-management logic that keeps the context of one client or engagement separate from every other. It offers five actions:

- new
- list
- switch
- close
- detach (practice-level)

A lawyer advising two clients on AI governance could use new to start a workspace for each client and switch to move between them.